**Q: Starting from nothing, what are the steps to get my own desktop extension running in Claude Desktop?**

A desktop extension is packaged as an MCP Bundle (MCPB), a `.mcpb` file, and building one takes five steps.

1. Install the MCPB CLI.

```bash
npm install -g @anthropic-ai/mcpb
```

2. Write an MCP server that uses the stdio transport, with the MCP SDK (`@modelcontextprotocol/sdk`).
3. Generate `manifest.json`.

```bash
mcpb init
```

4. Pack the bundle.

```bash
mcpb pack
```

5. Double-click the generated `.mcpb` file to install and test it in Claude Desktop.

Before you distribute the bundle to anyone, review the testing and best-practices guidance in the MCPB README to ensure quality. The `modelcontextprotocol/mcpb` repository on GitHub also has an examples directory that includes a Hello World.